# Two Views of a Session: The Live Stream and the Event History

Claude Managed Agents, a beta feature whose C# methods are under `client.Beta`, exposes a session's events in two ways. The stream delivers server-sent events as they happen, and only those that occur after it connects. The history is a paginated list of the session's events. A client that stays connected needs only the stream, but a client that loses its connection needs both.

Losing the connection is a case to plan for. The stream can finish early or throw while the agent's turn is still under way, and a stalled stream throws `TaskCanceledException`. The client responds by connecting again. It does not repeat the user message that started the turn.

Recovery follows a fixed order: the stream first, the status second and the history third.

```csharp
var events = client.Beta.Sessions.Events;

using var stream = await events.WithRawResponse.StreamStreaming(session.ID);
var status = (await client.Beta.Sessions.Retrieve(session.ID)).Status;
var history = (await events.List(session.ID)).Paginate();
```

The `WithRawResponse` form matters here, because plain `StreamStreaming` does not connect until the caller starts reading it. With the stream already open when the history is read, an event may show up in both views, and the client tells repeats apart by event ID. With the history read first, an event that occurred between the two calls would come too late for the list and too early for the stream.

Both views use one set of types. The `.Value` of a history item holds the same classes as the `.Value` of a streamed event, such as `BetaManagedAgentsAgentMessageEvent` or `BetaManagedAgentsSessionStatusIdleEvent`, so a single style of `switch` statement reads either one.